When a click lands on a sandboxed desktop during a Claude task, the developer's application performed it, not Claude. Claude only issues tool use requests. The application takes each request, converts it into an action in its computing environment, collects what came out (a screenshot or command output, for instance) and sends that back. This indirect arrangement, with no link from Claude to the machine, is how the computer use tool works.